The head of a small biotech team has been shown model-generated human gene activity data by one of her analysts, and she asks what the vendor says it is good for. The data came from Synthesize Bio, a plugin for Claude whose platform produces expression profiles with its Gene Expression Model (GEM). Synthesize Bio's listing in the Claude marketplace answers her question in one sentence: "You can use this gene expression data just as if you had done a laboratory experiment on human samples." In other words, the company presents GEM's output as usable in the same way as results from bench work on human material. That statement is Synthesize Bio's claim about its own product, and the data itself is generated from a "virtual human" in response to a written prompt.